**How far category definitions alone go**

An accuracy of 0.74 on a 68-ticket, 10-category insurance test set shows what Claude Haiku 5.5 achieved when given only category definitions and a ticket. That beats chance by a wide margin, yet none of the 7 General Inquiries tickets was labeled correctly (recall 0.00), and Billing Inquiries reached only 0.50 precision and 0.50 recall. Mix-ups among similar categories point to a need for more context in the prompt. These figures belong to `simple_classify`, the prompt-only Python classifier in the Claude Cookbook guide "Classification with Claude".